`deliveryStatus.throttled` and `retryAfterMs` are the fields through which a server reports webhook throttling in the Model Context Protocol (MCP) Events extension (SEP-3415, created 2026-10-05). A server that rate-limits its outbound webhook deliveries surfaces that fact in these fields on the next refresh, when the client renews the subscription's TTL. They serve as a visibility hint for the client and are not a backpressure mechanism.